Directing the work, setting intent and owning final approval were the focus of Anthropic's human engineers as of July 21, 2026, while much of the writing and merging was done by AI. More than half of all code was being merged by the company's internal version of Claude Tag, and roughly 80% of the merged code had been authored by Claude. Jason Clinton, Anthropic's Deputy CISO, gave these figures in "How Anthropic secures its AI-native software development lifecycle."